**`between_tools` and progress summaries on Claude Sonnet 5.5**

The `between_tools` thinking type runs Claude Sonnet 5.5 without up-front thinking and is accepted at `high` effort or below:

```json
{"thinking": {"type": "between_tools"}}
```

In this mode the progress-update `thinking` blocks, which carry the model's longer notes between tool calls, already hold their summaries. A client can show them by rendering each `thinking` block that has text. The `display` field should be left out, since `between_tools` rejects every `thinking` field other than `type` with a 400 error.